An operations director has watched one successful AI pilot spark requests from a dozen teams. She worries that growth will become haphazard, and she is unsure how the heavier workloads would be run at scale.

Prosper Global, a global humanitarian organization piloting Claude, described its approach to both issues in its customer story on claude.com. On control, Nayid Orozco, its AI Solutions and Delivery Manager, said: "Underneath all of it, we are building an AI adoption and governance framework so that expansion stays deliberate and responsible rather than ad hoc." The framework was still being built when he spoke. On capacity, he said that moving the heavier production work onto the Claude API is what makes that scale "realistic rather than theoretical." Prosper Global uses the Claude Enterprise interface for day-to-day work and the Claude API for production work such as automated grading of community feedback.